**Q: Exact exit conditions for `stream.each` on a Claude Managed Agents session? Ruby.**

A: There are two. Break when a `:"session.status_terminated"` event arrives. Also break when a `:"session.status_idle"` event arrives, provided its `stop_reason.type` is anything other than `:requires_action`.

```ruby
stream = client.beta.sessions.events.stream_events(session.id)

stream.each do |event|
  case event.type
  in :"session.status_idle"
    break unless event.stop_reason.type == :requires_action
  in :"session.status_terminated"
    break
  else
    # handle or ignore other event types
  end
end
```

The exception on idle exists because `requires_action` means that the session is waiting on your client, so the loop must keep reading and answer the pending calls. A `:"session.error"` event isn't on the list either: work can stay open after one, so report it and carry on streaming.